Claude Opus 5.5 is priced at $4 per million input tokens and $20 per million output tokens in USD, and its thinking is billed as output. Take a Claude API request with a 2,000-token prompt, 3,000 tokens of thinking and a 500-token answer. The prompt costs $0.008, the thinking $0.06 and the answer $0.01, which makes thinking the biggest item. On the following turn, the 3,000 thinking tokens return as input together with the prompt and the answer.